Request count and model choice separate the two beta ways of retrying on another model after a safety classifier declines a Claude API request. In one, each new attempt is an additional request made through the SDK; that is client-side fallback. In the other, the retry stays within one request while the developer is limited to naming permitted models; that is server-side fallback.